`instructions` (spelled `Instructions` in the C# and Go SDKs) is a string on the `compact_20260112` edit that becomes the whole summarization prompt. In threshold compaction, the Claude Messages API's beta feature for summarizing older context at a token threshold (header `compact-2026-01-12`), the string is not appended to the default prompt. The default is dropped entirely, so anything the summary must contain has to be requested in the string itself.

```python
context_management={
    "edits": [
        {
            "type": "compact_20260112",
            "instructions": "Focus on preserving code snippets, variable names, and technical decisions.",
        }
    ]
}
```